The Meeting SDK macOS 5-Minute Preflight Runbook, in the partner-built Zoom plugin of the anthropics/knowledge-work-plugins repository, gives this lifecycle order for a Zoom Meeting SDK macOS app:

1. Initialize the SDK and register event handlers.
2. Authenticate the SDK session/token.
3. Join or start the meeting or webinar with role-appropriate credentials.
4. Handle in-meeting events and network/media state updates.

The runbook asks developers to confirm this order before deep debugging.